Priya is building a plant-watering reminder app for iPhone and keeps the work in a project in Claude Code Desktop. She asks Claude to check a new screen and wonders how it could, since the simulated iPhone lives on her laptop.

The gap is real: in Projects, Claude works in the cloud by default, while Apple's iOS Simulator runs on her Mac. Remote Control bridges the two. It lets Claude work on the Mac instead of in the cloud, so Claude can test the app there, and Priya can watch in the iOS Simulator pane, the live view of the simulated device next to the conversation.

The pane is in public beta on macOS for Pro, Max, Ultra, Team, and Enterprise plans. Enterprise organizations with a HIPAA configuration enabled and users of a third-party provider don't have it. Testing from Projects needs Claude Desktop v19.28495.0 or later.